Human sign-off gates all implementation in a migration run with Anthropic's Claude Code Migration Kit. To inform that decision, Claude presents the counts, the unresolved UNKNOWN rows and the rulebook-versus-inventory conflict list. It also estimates how long the stress test, which comes next, will take, in both wall-clock minutes and active-attention minutes, working from the new row counts. This handoff is how the kit's gap inventory prompt, `prompts/02-gap-inventory.md`, concludes its step.